**Which SDK methods do I call to store secrets for Claude Managed Agents?**

*Just the method names, please. I can see `client.beta` in the Claude SDK but don't know where secrets go.*

You need two calls. A vault is the store for credentials that Anthropic manages on your behalf, and `client.beta.vaults.create(...)` makes one. `client.beta.vaults.credentials.create(...)` then adds each credential to it.

```
client.beta.vaults.create(...)
client.beta.vaults.credentials.create(...)
```

Before the first call, decide how to divide your vaults. You can create one for each tenant or user, or a single shared vault, whichever matches how your product is modeled. These two calls only set up storage. A session uses the credentials once you name the vault in `vault_ids` when creating that session.